To save wiring, a developer at a farming cooperative has her MCP gateway copy incoming headers straight through to the grain price and soil data tools behind it. Those headers now include the agent identity token, a short-lived JWT that her self-hosted Claude Managed Agents server signs to name the calling agent.

A gateway should never pass that token on. Anyone who holds it can act as the agent at its audience until it expires, so forwarding it hands every downstream tool the ability to impersonate the agent at the gateway.

Instead, the gateway verifies the token, applies its access rules to the `agent_id` claim, and then calls each tool with the gateway's own credential. Her header copying must leave the token out, whether it arrived in `Authorization` (from an `auth` entry) or in `Agent-Identity-Token` (from an `agent_token_header` entry).